The parking-garage company had a Python prototype that answered permit questions with Claude from Azure Kubernetes Service (AKS). Production code is C#, the customer portal is PHP, and the developer's search for the Python parameter name found nothing in either.

Each Anthropic SDK spells this option its own way. It is the place where Workload Identity Federation receives the identity token, which here is the Microsoft Entra token that gets exchanged for an Anthropic access token.

| SDK language | Option |
| --- | --- |
| Python | `identity_token_provider` |
| TypeScript | `identityTokenProvider` |
| PHP | `identityProvider` |
| C# | `IdentityTokenProvider` |
| Go | `option.WithFederationTokenProvider()` |
| Java | `IdentityTokenConfig` |
| Rust | `.identity_token()` |

The C# service therefore uses `IdentityTokenProvider` and the portal uses `identityProvider`, which is the shorter name without "Token". With the option supplied, the SDK handles the exchange at `POST /v1/oauth/token` and the refreshes.